**Why the test tool call may need repeating after adding a host**

Another install may be the one that answers your test, since any connected tunnel client of a Claude Enterprise MCP tunnel can receive a request. So after running `docker compose up -d` on the added Docker Compose host and checking the connection, repeat the tool call as often as it takes. The signal to stop is a `request completed` entry with status `200` or `202` in that host's own `mcp-proxy` log.